An equity researcher tests a new internal assistant by asking about a company's risks. The assistant, which sends Claude only the best-matching part of the financial report, returns an accurate list of threats. It says nothing about the company's plans for handling them, even though she knows the report covers that.

The assistant uses Retrieval Augmented Generation (RAG), which splits a document into chunks and puts only the relevant ones in the prompt. She has met a known pitfall of RAG: the included chunks might not contain all the context Claude needs. Here the prompt held just the "Risk Factors" section. The "Strategy Outlook" section, which addresses how the company plans to handle those risks, was left out, so Claude never received it.

The place for the developers to look is the step that selects which chunks go into the prompt.